**Case study: a latch mechanism and an RFP response**

Consider a hypothetical disclosure run through `/ip-legal:invention-intake`, the first-pass screening skill in the ip-legal plugin of Anthropic's claude-for-legal repository. An engineer describes a new latch mechanism for a product the company plans to distribute and reports that no units have been sold.

On detectability, which measures whether a competitor's infringement could be spotted, the latch fits the skill's high-detectability (✓) list as a physical mechanism in a distributed product that can be reverse-engineered. The list has three other entries: consumer products in which the invention is visible, published APIs, SDKs or protocols that show up in network traffic or integration docs, and compiled code carrying distinctive signatures in a distributed binary.

The bar-date screen needs more than the statement that nothing has sold. Claude works through the specific items that the skill names. Were papers submitted to journals or conferences? Submitting is not publishing, yet the journal's policy and any preprints have to be checked. Did anyone speak at a conference, a meetup or a company event open to non-employees? Was anything posted to a public repo, blog, social media account or forum? Has there been a product release, even a limited beta? Did investors or board members who were not under a nondisclosure agreement hear about it? Was there sales activity, including quotes, offers for sale or responses to a request for proposal (RFP)?

In this case the engineer recalls that the sales team answered an RFP and described the latch. According to the skill, the on-sale bar reaches offers for sale of a product embodying the invention and is not limited to completed sales, and an RFP response describing the invention can trigger it. The latch therefore keeps its ✓ for detectability, while the RFP response raises a bar-date issue despite the absence of any completed sale.